A team running older Sonnet and Opus models on the Claude API faced two separate deadlines after November 2026. The earlier one arrived on November 30, 2026: that was the retirement of Claude Sonnet 4.5, and the recommended replacement was Claude Sonnet 5.5. The later one was January 22, 2027, the scheduled retirement of Claude Opus 4.5, whose deprecation had been announced on November 23, 2026 with Claude Opus 5.5 named as the migration target. Teams on other platforms need to check Model deprecations for the dates that apply there.